**Running computer use on Amazon Bedrock with Claude Opus 5.6**

A computer use agent on Amazon Bedrock that ran on Claude Opus 5.5 can start receiving 400 errors once it targets Claude Opus 5.6. This happens when its requests still include the `computer_20251124` tool, which the newer model rejects. Two changes resolve the problem: updating the agent loop and adopting the toolset that computer use on Bedrock requires with this model, `computer_toolset_20260801`.